**Response of List Telemetry Destination Workspaces**

List Telemetry Destination Workspaces, the beta Claude API endpoint at `GET /v1/organizations/telemetry_destinations/{destination_id}/workspaces`, responds with two fields. `data` is an array of `BetaTelemetryDestinationWorkspace` entries, the ones on the current page of the telemetry destination's workspace list, ordered newest first. `next_page` is either a string cursor for the following page or null when the current page is the last.